`.worktreeinclude` is the file for listing git-ignored files, such as `.env`, that should be copied into new worktrees for Code sessions in Claude Desktop. It matters more since v4.16336.0 (2026-11-03), which stopped running git's `post-checkout` hook when Claude Desktop makes a worktree. Claude Code's own worktrees do not run that hook either. Other hooks, including `pre-commit`, still run for commits made in the worktree.